# Two configurations on one computer: Claude Desktop and Claude Code

An administrator who moves Claude Desktop from a cloud provider to Claude Enterprise edits the app's policy or profile, yet that is only one of two configurations involved. Claude Code keeps managed settings of its own, apart from Claude Desktop's, and checking them is a step of the migration. On Windows, for example, they may be held in the `Settings` value under `HKLM\SOFTWARE\Policies\ClaudeCode`, or in `C:\Program Files\ClaudeCode\`, as `managed-settings.json` and the `managed-settings.d` folder.

The first thing these settings influence is whether Code in Claude Enterprise continues to use a Claude apps gateway. It can continue when `forceLoginMethod` has the value `"gateway"` or when `forceLoginGatewayUrl` is present. Having no managed settings doesn't rule the gateway out, because on such a computer a user who signed in to the gateway in Claude Code stays on it. Deleting the two keys also reaches Claude Code in a terminal, which stops using the gateway and prompts for a new sign-in, even for users who remain with the cloud provider.

The second is whether work can start at all. Where `allowedProviders` is set, `"anthropic"` has to be in the list. Tasks in Claude Enterprise need that value to start. Code sessions and terminal Claude Code need it too when they don't go through the gateway.

Both edits widen who can sign in. Once the two gateway keys are gone, or once `"anthropic"` is on the list, Claude Code in a terminal also accepts Anthropic accounts from outside the organization, until the administrator restricts login to the organization.